**How far to trust `prefix_diff.py --scan`**

`prefix_diff.py --scan` outputs regex leads, not findings. Each lead must be read and then confirmed, either with the script's pair diff, which compares consecutive captured requests, or with the Claude API's response. An empty result does not prove compliance with the preserved thinking check, which on models such as Claude Fable 5.1 and Claude Haiku 5.5 requires the conversation before a `thinking` block to match its `signature`. An application can always express an edit in words the patterns do not know. The scan is therefore optional, while reading the code by hand is mandatory.